**Briefing: Cost and Workload Results Reported for brand.ai**

**Subject.** Brand.ai offers a brand management platform powered by Claude. The figures below are those reported in Anthropic's brand.ai customer case study.

**Cost.** Brand compliance is the work of keeping content in line with a brand's standards. Enterprise clients had been spending $5M per year on it. Using the platform, they brought that spending down to a small fraction of the amount, and consistency improved at the same time. The case study does not give the exact new figure.

**Workload.** A single copywriter was able to manage 600 pieces of content.

**Reach.** The platform kept brands consistent across thousands of global touchpoints.

**A customer's view of the baseline.** Brian Irving, Chief Marketing Officer at Lyft, described the kind of work these results replace. In his words, "brand has always been important but incredibly manual, time consuming and expensive work, especially at a global scale." He called brand.ai "the first tool I've seen that actually understands the brand and culture and powers better, faster work for marketers and partners."

**Where the savings are meant to go.** Brand.ai co-founder Chelsey Susin Kantor framed the lower cost as a chance to redirect resources. Once routine brand management is automated, she said, "Now you can focus those dollars and humans' energy on growing the brand rather than policing it."

**Reading the numbers.** The $5M reduction applies to enterprise clients and is an annual figure. The statements from Irving and Kantor are their own assessments.